**The `anthropic-beta: agent-memory-2026-07-22` header on List Memory Versions**

`anthropic-beta: agent-memory-2026-07-22` is the beta header that example requests carry when calling List Memory Versions, the beta endpoint that lists a memory store's version history. It is sent alongside the version header `anthropic-version: 2026-10-21`. The pair is identical in the examples for the Claude API, Claude Platform on AWS and Google Cloud (Anthropic managed).

```bash
-H 'anthropic-version: 2026-10-21' \
-H 'anthropic-beta: agent-memory-2026-07-22'
```